# The minimum access for Claude Code inside a launcher's macOS sandbox

Claude Desktop on 3P can start Code sessions through a corporate launcher, a program that the organization uses to start Claude Code. On macOS, a launcher that places Claude Code in its own sandbox has to grant four kinds of access. The lists below are a minimum, added on top of Apple's `bsd.sb` profile and `process-fork`.

**Run and read**, each by its resolved path:

* The engine that Claude Desktop passes to the launcher, under `~/Library/Application Support/Claude-3p/claude-code/`
* `/bin/sh`, `/bin/bash` (which `/bin/sh` runs), and `/usr/bin/plutil`
* The user's login shell and the `apiKeyHelper` command
* Programs that users' commands need, such as `git`

**Read:**

* The certificate files and `/etc/hosts`
* `/Library/Application Support/ClaudeCode/`
* `~/Library/Application Support/Claude-3p/local-agent-mode-sessions/`
* `com.anthropic.claudecode.plist` under `/Library/Managed Preferences/`
* `~/Library/Caches/claude-hostloop-plugins/`
* The owner and permissions of `/`, `/Library`, `/Library/Application Support`, and `/Library/Managed Preferences`

**Write:**

* The project folder
* `~/.claude`, and `~/.claude.json` with its `.lock` and `.tmp.*` files
* `$TMPDIR`, `/private/tmp/claude-<uid>/`, and `/private/tmp/claude-*-cwd`

**Connect:**

* The gateway
* `/private/var/run/mDNSResponder`, to look up the gateway's name

One deny rule follows these grants. Claude Desktop and macOS's developer tools also use files in the user's temporary folder, and they do so outside the launcher's sandbox. To stop Claude's commands from changing those files, a `sandbox-exec` profile adds this rule after the rules that allow writes:

```text
(deny file-write* (regex #"^/private/var/folders/[^/]+/[^/]+/T/(\.?com\.anthropic\.|android-setup\.|ccd-|claude-|dxt-|hlsp-|mcpb-|xcrun_db)"))
```